A research director at a drug discovery startup is wondering whether her team should narrow its focus. Nothing has broken and she has no new idea to present, only a question about direction.

That fits the "Ask a Strategic Question" option of the scientific-problem-selection skill, part of the bio-research plugin in Anthropic's anthropics/knowledge-work-plugins repository. Claude starts with: "Tell me the short version of your question (1-2 sentences)." It replies with a summary of no more than one paragraph that notes the broader context and rephrases the question to highlight its crux, confirming alignment with her thinking.

Claude then asks for two things, however briefly stated: the setting, meaning whether the question concerns a current or a future project, and a bit more detail about what she is thinking. From there it draws on the framework modules most appropriate to the question.